From a shell, a Plugin's versions come back newest first after a single GET request. Put the Plugin's ID in `PLUGIN_ID` and an accepted key, such as an Admin API key with the `read:plugins` scope, in `ANTHROPIC_API_KEY`, then run:

```bash
curl https://api.anthropic.com/v1/organizations/plugins/$PLUGIN_ID/versions \
    -H 'anthropic-version: 2026-10-21' \
    -H "Authorization: Bearer $ANTHROPIC_API_KEY"
```

This command calls the Claude Plugins API endpoint named List Plugin Versions. It needs a Claude Enterprise organization; Claude Platform (Claude Console) organizations and those with HIPAA readiness enabled are not supported.